GUDID, 21 CFR 820 (QSR) and 21 CFR 800-1299 make up the "Other" category in the FDA device resource table of the Clinical Trial Protocol skill, which Anthropic publishes in the GitHub repository anthropics/healthcare. GUDID, reached at accessgudid.nlm.nih.gov, is listed for device identifiers. 21 CFR 820 is listed for quality system requirements, and 21 CFR 800-1299 is listed for general device regulations.